**`tunnel --no-autoupdate run --url http://localhost:8080`**

`tunnel --no-autoupdate run --url http://localhost:8080` is the command for the `cloudflared` service in the Docker Compose install of MCP tunnels on Claude Platform (research preview). Its `--url` flag names the forwarding target, the proxy on port 8080. In the manual flow no ingress rules are pushed, so dropping the flag leaves cloudflared with no route for incoming requests, and it answers each one with a 503.

```yaml
command: tunnel --no-autoupdate run --url http://localhost:8080
```